Caching gets implemented before an effort reduction in Claude API cost work, even if the effort change sits at the top of the savings list. The reason lies in the two kinds of lever: free wins such as prompt caching leave output quality intact, while tradeoffs such as effort and model choice give up intelligence for cost. The size of a lever's estimate does not alter that sequence, which is why the shortlist is described as ranked by savings ceiling, not by application order.